Elif is a contractor with two clients. In the morning she works in Claude Code for a hospital whose Claude Enterprise organization has the HIPAA configuration applied. After lunch she runs `/login` in the same terminal session and switches to her second client, a retailer without that configuration. WebFetch is still unavailable, and so is `/feedback`.

Switching organizations with `/login` doesn't clear the restrictions, because the HIPAA status lasts until Claude Code restarts. Anything that the configuration turned off for the hospital work stays off in that running session, whichever organization she has since signed in to. This holds for both the unified and the earlier HIPAA configuration.

To end the carried-over status, Elif quits Claude Code and starts it again for the retailer's work.